`state` and `iss` are checked when a person returns from your sign-in request in connector sign-up with Claude, a Claude Platform beta. Your server finds Claude's saved authorization request by the returned `state` and checks the callback's `iss`. If `state` matches neither a saved request nor a flow that your product started, or if `iss` is missing or wrong, redirect to an error page on your own site. Claude's `redirect_uri` is not the destination in these cases.